**I was going to put "be professional" in our Claude org instructions. Is that enough?**

It's too vague. Organization instructions, the custom instructions that Owners and Primary Owners on Claude Team and Enterprise plans set for everyone in chat, Claude Cowork, and Claude Code, should give concrete direction. "Be professional" names a goal without saying what behavior you want.

Spell out the behavior instead, for example: "Respond in formal English. Don't use contractions, slang, or emojis." That version is still short, which matters because organization instructions are included in every message sent by everyone in the organization, and it tells Claude exactly which register to use and which things to leave out.